**The `user.custom_tool_result` event in Claude Managed Agents**

`user.custom_tool_result` is the event that returns a custom tool's result to a Managed Agents session (beta). Its `custom_tool_use_id` identifies the tool use being answered, `content` is a list of blocks holding the result, and `is_error` is a boolean marking whether the result is an error. A successful result looks like this:

```json
{
  "type": "user.custom_tool_result",
  "custom_tool_use_id": "sevt_abc123",
  "content": [{ "type": "text", "text": "Result data" }],
  "is_error": false
}
```